`updated_permissions`, the list of permission updates on the Python Agent SDK's `PermissionResultAllow`, may hold at most 4,096 items. Above that, Claude Code treats the result as invalid and denies the tool call. Every `PermissionUpdate` counts as one item, and so does every entry in its `rules` or `directories` list. The denial message ends with this text:

```
updatedPermissions may hold at most 4096 updates, rules and directories in all.
```

Returning 4,096 items or fewer avoids the denial.